The beta header `output-300k-2026-03-24` applies to the Message Batches API, where it allows up to 300k output tokens. The supported models are Claude Opus 5.5, Claude Opus 5, Claude Opus 4.8, Claude Opus 4.7, Claude Opus 4.6, Claude Sonnet 5.5, Claude Sonnet 5, Claude Sonnet 4.6 and Claude Haiku 5.5. Claude Mythos 5 is absent from that group; its stated max output is 128K tokens on the synchronous Messages API.